`/summarize`, the slash command that summarizes research notes in the research-agent demo of Anthropic's anthropics/claude-agent-sdk-demos repository, calls for a Key Insights section written as bullet points. Claude is to list the top 5-7 most important findings, rank them by significance, and make each insight actionable.